**Getting started with the Fingerprint connector**

The Fingerprint connector for Claude works with a Fingerprint account, and connecting that account is how a user gets started. People who are new to Fingerprint, the device intelligence platform behind the connector, can sign up for free at fingerprint.com. The connector itself is listed in the Claude marketplace, where its page has an "Add to Claude" button.